A graduate student automating her inbox cleanup fetches every message and filters by sender and age in a loop. She would rather have one search return only the old newsletters.

The archive-old-newsletters action handler in the email-agent demo of Anthropic's claude-agent-sdk-demos repository does that with a Gmail query. The handler is the TypeScript function behind a one-click chat button, and `daysOld` is its age threshold in days. It computes a cutoff date, turns the ISO date's hyphens into slashes and puts the result after `before:`:

```typescript
const cutoffDate = new Date();
cutoffDate.setDate(cutoffDate.getDate() - daysOld);
const dateStr = cutoffDate.toISOString().split('T')[0].replace(/-/g, '/');

const query = `(from:newsletter@techcrunch.com OR from:crew@morningbrew.com OR from:noreply@hackernewsletter.com) before:${dateStr}`;

const emails = await context.emailAPI.searchWithGmailQuery(query);
```

The three sender addresses are fixed in the query string, so she would swap in the senders of her own subscriptions.